# Study note: two dates on which one Claude model retired and another was deprecated

Some dates appear more than once in Anthropic's model lifecycle history, and they are easy to confuse. Deprecation means a model still functions but has been given a retirement date and a recommended replacement. Retirement means requests to the model fail.

**October 28, 2025.** On this day the two Claude Sonnet 3.5 models, `claude-3-5-sonnet-20240620` and `claude-3-5-sonnet-20241022`, were retired. Their deprecation dated from August 13, 2025. Claude Sonnet 3.7 (`claude-3-7-sonnet-20250219`) was deprecated the same day, so a team that moved from Claude Sonnet 3.5 to Claude Sonnet 3.7 at that point had another migration ahead.

**February 19, 2026.** Three events share this date:

- Claude Sonnet 3.7 was retired on the Claude API.
- Claude Haiku 3.5 (`claude-3-5-haiku-20241022`), deprecated since December 19, 2025, was retired on the Claude API.
- Claude Haiku 3 (`claude-3-haiku-20240307`) was deprecated, and its Claude API retirement followed on April 20, 2026.

Version numbers are a poor guide to the order. Claude Haiku 3.5 left the Claude API about two months before Claude Haiku 3 did.

The replacements sort by family. Code that still names either Claude Sonnet 3.5 ID or the Claude Sonnet 3.7 ID should move to `claude-sonnet-5-5`. Code that names Claude Haiku 3 or Claude Haiku 3.5 should move to `claude-haiku-4-5-20251001`. These dates cover Anthropic-operated platforms, while Amazon Bedrock and Claude Models on Google Cloud (Google managed) keep their own schedules.